**Ack-then-silence (On-Call Kit)**

Ack-then-silence is a paging-ladder state in the ONCALL.md policy of Anthropic's On-Call Kit. It applies when a page has been acknowledged, nothing follows for a set period, and the page condition persists. The template's placeholder for the period is `{{30 min}}`. The policy then has Claude post one, and only one, in-thread nudge that names the still-firing signal. It adds: "Never re-page an acked incident on your own." As with the ladder's other states, the event gets a line in `paging-log.md`.